A QA lead runs a test-writing agent in staging. It keeps asking for new hosts, and he has to choose who answers the requests that fall within the agreed limits.

The setting is `review.mode` in `agentpolicy.yaml`, part of the openshell-policy quickstart in anthropics/claude-quickstarts. It matters only where proposals (rules a blocked agent asks for) are on, and it decides what happens to a proposal inside the ceiling, the signed cap on network access.

With `manual`, the proposal is recorded as "recommend approve" and left for a person, who uses `openshell rule approve`. With `auto-within-ceiling`, the demo's mode, it is approved if NVIDIA OpenShell's own risk check also reports no findings. With `claude`, which is experimental, it goes to a reviewer agent that may approve, reject with guidance, or escalate.